# Code review: archiving an environment on Claude Platform on AWS

A teammate submitted this script to archive an environment through the Claude API's beta Archive Environment endpoint on Claude Platform on AWS:

```bash
curl https://api.anthropic.com/v1/environments/$ENVIRONMENT_ID/archive \
    -X POST \
    -H "Authorization: Bearer $ANTHROPIC_API_KEY"
```

**Comment 1: wrong host.** `api.anthropic.com` is the direct Claude API. The AWS call goes to `aws-external-anthropic.$AWS_REGION.api.aws`, and the path after the host stays the same.

**Comment 2: wrong authentication.** A Bearer Anthropic API key is the scheme for `api.anthropic.com`. On Claude Platform on AWS the request is signed with SigV4, the AWS request-signing scheme, using curl's `--aws-sigv4` and `--user` options plus an `x-amz-security-token` header. Google Cloud (Anthropic managed) differs again, with a gcloud application-default access token.

**Comment 3: workspace missing.** On AWS the workspace ID is passed in the `anthropic-workspace-id` header. Google Cloud puts it in the URL path with the project, so that pattern should not be copied here.

**Comment 4: version and beta headers missing.** Anthropic's reference calls on all three platforms send `anthropic-beta: managed-agents-2026-04-01` alongside `anthropic-version: 2026-10-21`. Please add both.

The corrected script:

```bash
curl https://aws-external-anthropic.$AWS_REGION.api.aws/v1/environments/$ENVIRONMENT_ID/archive \
    -X POST \
    -H 'anthropic-version: 2026-10-21' \
    -H 'anthropic-beta: managed-agents-2026-04-01' \
    --aws-sigv4 "aws:amz:$AWS_REGION:aws-external-anthropic" \
    --user "$AWS_ACCESS_KEY_ID:$AWS_SECRET_ACCESS_KEY" \
    -H "x-amz-security-token: $AWS_SESSION_TOKEN" \
    -H "anthropic-workspace-id: $ANTHROPIC_AWS_WORKSPACE_ID"
```

**What was already right.** The draft uses `POST`, places the `environment_id` string in the path, and sends no body. The corrected version keeps all three choices.